SearchAtlas Toolkit is a plugin listed on the Claude marketplace, where it is described as the "Official SearchAtlas command-line toolkit." It provides workflows in five areas: SEO (search engine optimization), Google Business Profile (GBP), PPC (pay-per-click advertising), content, and AI visibility. According to the listing, these workflows are powered by the SearchAtlas MCP, with MCP standing for Model Context Protocol.